**HIPAA readiness on the Claude API: if the data isn't purged immediately, what is actually protecting it?**

Three kinds of safeguards: encryption, access controls, and audit logging. Together they protect protected health information (PHI) throughout its lifecycle.

The two arrangements work on different principles. Zero data retention (ZDR) is about not keeping data: Anthropic does not store prompts or responses at rest once the API response is returned, except where needed to comply with law or combat misuse. HIPAA readiness does not require immediate deletion. It applies a broader set of privacy and security safeguards than ZDR does, which is why an organization handling PHI uses HIPAA readiness and does not also need ZDR.